**`/security-review` and `origin/HEAD`**

Claude Code's `/security-review` command builds its review context by diffing your branch against `origin/HEAD`, the local ref that records which branch is the default on the `origin` remote. If the ref doesn't exist, the git commands that gather the diff fail and the review stops before it starts:

```text
Error: Shell command failed for pattern "!`git diff --name-only origin/HEAD...`": [stderr]
fatal: ambiguous argument 'origin/HEAD...': unknown revision or path not in the working tree.
```

The message may quote `git log` or a different `git diff` instead.